**How to keep copies of scheduled run transcripts with the Claude Compliance API**

This procedure is for Claude Enterprise organizations, the only ones with access to the session endpoints. Coverage of some products is in beta.

1. **Authenticate with the right key.** Use a Compliance Access Key that has the `read:compliance_user_data` scope. An Admin API key (`sk-ant-admin01-...`) gets 403 Forbidden from the session endpoints.

2. **Read from the remote family.** The remote session endpoints return sessions that run in the cloud, and their list includes cloud runs of Cowork scheduled tasks.

3. **Write down what the export will miss.** Most runs of Claude Code cloud scheduled tasks never appear in that list, so an export built on it is not a full record of them.

4. **Allow for the exception.** A Claude Code task run that belongs to a project in the new projects experience can be returned. Avoid logic that treats such a run as impossible, and avoid reading its presence as proof that other Claude Code task runs are covered.

5. **Fetch and store each transcript you must keep.** The transcript holds the user prompts, assistant responses, and tool calls and results of the session. Save it in your own storage.

6. **Repeat on a regular schedule.** A user is free to delete a scheduled task whenever they choose. That action deletes every session the task's runs started, and the Compliance API has no means of bringing those sessions back.

Step 6 determines what survives. If a task ran several times after your latest export and its owner then deletes it, those later transcripts can no longer be retrieved through the Compliance API.